Using the Remote MCP server inside a given Contentful environment depends on an installation step that comes first. Until a particular app has been installed in that environment, the server cannot be used there. Under the heading "Requirements," the Claude marketplace page for Contentful MCP identifies what has to be installed: the Contentful Remote MCP App, which makes Contentful spaces accessible to AI agents.